Choosing between client-side and server-side handling of refusals in a Claude API application is easier with both versions in view. On the client, the work involves middleware registration and fallback state. On the server side, it is expressed through a parameter named `fallbacks`. Anthropic's SDK repositories on GitHub, apart from the Rust one, illustrate each approach with code that runs. That code is the set of refusal-fallback examples in the `examples/` directory.